A sales manager received a labeled pricing email that Claude refuses to read. A colleague later forwarded it to him with a short comment, and Claude summarized the forward, quoted text included. He asks why one copy was blocked and the other wasn't.

In Claude Desktop, the local Microsoft 365 connector checks an email's Microsoft Purview sensitivity label against the administrator's `sensitivityLabels` list, starting with version 5.1231.0. The original carries a listed label, so the connector blocks it and its attachments.

A reply or forward that quotes a blocked email is a different message. The list doesn't block it unless that reply or forward carries a listed label itself. The colleague's forward had no listed label, so the connector gave it to Claude. It would have been blocked only if the forward had carried one of the listed labels.